**`<example>` blocks in the chain-of-thought Text to SQL prompt**

An `<example>` block is one few-shot example, meaning a solved case placed in the prompt for Claude to follow. In the Claude Cookbook guide "Text to SQL with Claude" (September 23, 2024), every such block in the chain-of-thought prompt has three parts: a `<query>` with the natural language question, a numbered `<thought_process>`, and the matching `<sql>`. The numbered steps cover decisions such as which tables to join, which keys to match, what to filter and what to return.

```text
<example>
<query>List all employees in the HR department.</query>
<thought_process>
1. We need to join the employees and departments tables.
2. We'll match employees.department_id with departments.id.
3. We'll filter for the HR department.
4. We only need to return the employee names.
</thought_process>
<sql>SELECT e.name FROM employees e JOIN departments d ON e.department_id = d.id WHERE d.name = 'HR';</sql>
</example>
```